**Q: How does the sample TypeScript MCP chatbot remember what I asked earlier? What state does its main class keep?**

It keeps the conversation in a `messages` array, which is what lets Claude answer follow-up questions. In the TypeScript "Build an MCP client" tutorial for the Model Context Protocol (TypeScript MCP SDK 2.0.0 or higher), the `MCPClient` class declares these fields:

```typescript
class MCPClient {
  private mcp: Client;
  private _anthropic: Anthropic | null = null;
  private transport: StdioClientTransport | null = null;
  private tools: Anthropic.Tool[] = [];
  private messages: Anthropic.MessageParam[] = [];
  // constructor and methods follow
}
```

The connection consists of `mcp`, an MCP `Client`, and `transport`, a `StdioClientTransport`. The server's tools are stored in `tools` as `Anthropic.Tool[]`, and the conversation is typed `Anthropic.MessageParam[]`. The `_anthropic` field holds the Anthropic client once it has been created.